**Our release manager wants to track the connector sign-up review. What can she watch?** She asked me to forward Anthropic's notification when it arrives.

**Answer:** There won't be a notification to forward, since Anthropic sends no email about this review. For sign-up from your connector, a beta feature of Signing in with Claude, the result appears in the Claude Console. Open the OAuth app's **Settings** tab, find the connector under **Connectors**, and read the **Sign-up with Claude** column in its row. The column holds one of four values: **Test link only**, **In review**, **Live** or **Not approved**. Someone on your team needs to check it to learn how the review went.